**Q: A colleague put `max_items = 0` on our `anthropic_organization_users` data source. That means Terraform fetches zero users, doesn't it?**

No, it does the opposite. In the `anthropic_organization_users` data source of the Anthropic Terraform provider (public beta), `max_items` is an optional Number giving the maximum number of items to fetch, and a value of 0 means that all items are fetched. Leaving the argument unset has the same effect as 0. Your colleague's setting therefore places no cap on how many organization users are fetched into the `items` list.

To limit the fetch, supply the maximum you want. This block fetches at most 25 users:

```hcl
data "anthropic_organization_users" "capped" {
  max_items = 25
}
```